A memo of per-clause findings ranked by risk, carrying proposed redline wording where appropriate, is the product of an IP clause review in the anthropics/claude-for-legal repository. The findings call out gaps in assignment, unclear ownership, trouble with the scope of a license, and problems in IP warranties and indemnities. The yardstick is the practice profile kept in `~/.claude/plugins/config/claude-for-legal/ip-legal/CLAUDE.md`. This work is done by ip-clause-review, a skill of the ip-legal plugin.